**Checking what users submit through Zoom chatbot forms**

Text that a user submits through a form in a Zoom chatbot card should be handled as untrusted input. Values expected to have a particular type, such as dates and numbers, should always be validated on the server side. These two warnings apply to form submissions under the Zoom Chatbot API, which arrive via webhook. Both appear under the heading "Pitfalls" in the form-submissions example of the team-chat skill, part of the partner-built Zoom plugin for Claude in anthropics/knowledge-work-plugins.